**The rule of thumb for writing a skill**

A skill, meaning a folder with a `SKILL.md` that gives Claude Code instructions, is the right tool for institutional knowledge that must be applied consistently. That is the rule of thumb in Claude Academy's AI-native SDLC playbook. The rule has a negative half as well: don't write a skill for components that belong in `CLAUDE.md`, the file that keeps the agent's working knowledge in the repo, or in a prompt.